Every time Priya's team at a logistics company sends a design to engineering, something different turns out to be missing. She leads the team and wants a fixed set of headings to check each document against.

The `design-handoff` skill, part of the design plugin in Anthropic's GitHub repository anthropics/knowledge-work-plugins, supplies such a set. The skill has Claude generate developer handoff documentation from a design, and it groups what that documentation should include into five areas:

1. Visual specifications
2. Interaction specifications
3. Content specifications
4. Edge cases
5. Accessibility

Each area has its own items. Measurements fall under visual specifications, hover states under interaction, character limits under content, slow connections under edge cases and focus order under accessibility. Priya can run `/design-handoff` on a design or compare an existing document against these five headings.